Dropping `temperature` from a Messages API request and adding `/v2` to a Go import path are different kinds of edit. The first answers a change in the API itself, since `2026-10-21` returns a 400 error for that parameter. The second is required by the new major version of Anthropic's Go SDK. A migration of a Claude API integration from `2023-06-01` to `2026-10-21` covers both kinds: fixes for breaking changes that apply, and changes that the upgraded SDK or CLI requires. Test the result on `2026-10-21` first, then ship the fixes and the upgrade as a single release.